**Which platforms support Anthropic SDK OpenTelemetry tracing for Messages API calls?**

*We may move off the direct Claude API to a cloud provider. Will we lose our SDK spans?*

For the Messages API, you keep them. SDK tracing, where the Anthropic SDK emits an OpenTelemetry span per request it sends, is available for the Messages API with all models on seven platforms:

- Claude API
- Claude Platform on AWS
- Claude Models on Google Cloud (Anthropic managed)
- Amazon Bedrock
- Amazon Bedrock (bedrock-runtime)
- Claude Models on Google Cloud (Google managed)
- Microsoft Foundry

The feature's status is stable on each of these. Check again if you also use Managed Agents, because SDK tracing lists that API on only the first three platforms above.